**Q: What are the exit criteria for closing our Managed Agents `limited` sandbox migration ticket?**

For Claude Managed Agents (beta), two steps remain after the calls have been moved. First, clean up: remove each API key owned by another organization from everywhere the initial inventory looked, namely files, repositories, agent prompts, deployments and vault credentials. Second, verify by repeating that original search with the same strings, such as `ANTHROPIC_API_KEY`, `sk-ant-` and `claude_code/routines`.

Close the ticket when both checks pass: no sandbox code makes any call on your move list, and no API key from another organization remains. Keys from the session's organization and from trusted organizations stay in place at this point. Moving their remaining calls and removing them, even from vaults, is a separate job.